An insurance-quote assistant's infrastructure includes an Amazon S3 bucket registered with Anthropic, and one of its IAM roles is called `anthropic-efs-ingest`. The bucket's default encryption key has been changed. The engineer on call plans to delete the registration, register the same bucket name once more, and activate it.

That plan doesn't suit this setup. In customer-owned storage for Enterprise Frontier Safeguards, which is in beta on Claude Platform, a name like `anthropic-efs-ingest` marks a setup with fixed role names. For such a setup, the same bucket should not be registered again after the key changes. The engineer should create a new bucket with the setup file instead.

Activation has a related check. A new bucket whose roles have fixed names fails with a message starting "Anthropic could not assume the verify role", so the new bucket should be built from the setup file.